**I keep seeing the name Claude Tag and I'm new to all this. My impression is that it's Claude working inside Slack, but that humans still sign off on what it does. Have I got that right?**

Yes, that matches how Anthropic described it. The description of its webinar "Claude Tag on-call: A new teammate in your incident channel" defines Claude Tag as "Claude in Slack as a teammate, with people approving every action." It works inside a Slack channel. In the webinar's incident example, Claude drafts a fix as a pull request, and a person is the one who merges it.